Locker numbers at a train-station luggage service are three digits and never 000. The developer of its Claude API kiosk assistant expressed that rule with a regular expression on the locker field:

```
^(?!000)[0-9]{3}$
```

The tool is strict, meaning it has `strict: true`, and the request now fails with a message containing `Invalid regex in pattern field: ...`, where the dots stand for text that varies.

The `(?!000)` part is a lookahead. A strict tool's `pattern` can't contain a lookahead or a lookbehind, and a plain syntax error triggers the same message. Remove any lookahead or lookbehind, then correct any syntax errors that remain. The kiosk's own code can reject 000 after the call arrives. A similar message, `Unsupported regex feature in pattern field: ...`, covers other features, such as backreferences.